**The screen's price bar: low cell against the lower tier's medium cell**

The price bar of the cost-plausibility screen in a Claude cost search sets a candidate tier's low-effort cell against the medium-effort cell of the tier directly beneath it. A tier fails the bar only when no projection inside the documented error band comes in under that medium cell. One point estimate cannot show this, because measured projection errors have run about 2× optimistic and 2.8× pessimistic. Failing the bar is one of two conditions needed to move a tier out of the grid.